A travel-booking assistant's eval report clusters rows by language, although the developer wanted them clustered by task: flights, hotels, refunds. His adapter sorts each row's labels alphabetically before writing them out, so "de" lands ahead of "refunds".

Order matters in the hillclimb state schema (v2), which drives hillclimb eval reports. The `tags` array on an `Example` (one eval row) is ordered. `tags[0]` is the primary grouping key that the report UI clusters rows by, and it replaces the singular `category` field of schema v1. Further entries act as secondary filters.

The fix is to stop sorting and put the task first:

```json
{
  "id": "refund-07",
  "prompt": "Ich möchte meinen Flug stornieren.",
  "tags": ["refunds", "de"],
  "results": { "baseline": [] }
}
```

This row now clusters under `refunds`, and `de` remains available as a filter.